Workspace creation on Claude Platform is reserved for organization admins. Workspaces separate projects, environments, or teams inside one organization while billing and administration stay centralized. Members with the organization user or organization developer role can't create a workspace, and they get into one only when an admin adds them to it.